**How to start using Claude Code in an existing development setup**

1. **Check your operating system.** Claude Code runs on macOS, Linux, and Windows. Anthropic publishes full system requirements separately.

2. **Confirm that your account qualifies.** You need one of these: a Claude Pro, Max, or Ultra plan; a Team or Enterprise plan; or a Claude Console account.

3. **Download and sign in.** After downloading Claude Code, enter the credentials that match your account. Plan holders use their Claude credentials, and Console account holders use their Console credentials.

4. **Pick where to work.** Claude Code runs in your terminal and sits alongside whichever IDE and development tools you prefer, so your workflow does not have to change. If you are a Pro, Max, Ultra, Team, or Enterprise user, the Claude desktop app is another place to open it.

5. **Let it use your tools.** Claude Code can extend what it is able to do through tools that you already have. Two kinds are available to it: command line tools, such as Git, and MCP servers, such as the one for GitHub.

6. **Set its limits.** Claude Code is designed to stay within boundaries that you define. Three controls determine what runs with your approval and what runs without it: permission modes, allow and deny rules, and hooks. Reviewing them before the first task means you know which actions will wait for you.